**An old build image meets a new workflow**

A surf-forecast app is about to start syncing its Claude Managed Agents definitions from CI. The build container was assembled months ago, and nobody remembers which release of Anthropic's `ant` CLI it holds.

One command inside the container settles it:

```sh
ant --version
```

The number should be 2.18.0 or newer before the team relies on `ant apply`, the command that syncs resource files from a repo to the Claude API. An older CLI can refuse to apply some agent and deployment files.

If the image is behind, running the installer again upgrades it on Linux, WSL or macOS, and ending the line with `sh -s X.Y.Z` pins a version:

```sh
curl -fsSL https://platform.claude.com/install/ant.sh | sh
```